# Attestation in Enterprise Frontier Safeguards: a textbook passage

A platform serving Claude to end customers through Amazon Bedrock vouches for each customer before Enterprise Frontier Safeguards (EFS) can apply to them. The process has three stages: a local lookup, an attestation and Anthropic's approval.

The lookup happens on the platform's own systems and is the same check used on Claude Platform. Anthropic publishes eligibility lists whose IDs start with `elst_`. The platform asks for the newest one, downloads it and searches for the customer. The Anthropic account team has a script for the search, and it is also the contact when a customer is absent from the list.

The attestation is made while creating the user profile, the record that identifies the end customer to Anthropic. One policy name, `efs_edc_20261119`, ties the stages together: it selects the list, then keys the attestation. With the Anthropic Python SDK, both calls sit under `client.beta`:

```python
import anthropic

client = anthropic.Anthropic()

page = client.beta.user_profiles.eligibility_lists.list(
    policy="efs_edc_20261119",
    limit=1,
)
for version in page.data:
    print(version.id, version.file.size_bytes, version.file.sha256)

# After downloading that list and finding the customer in it:
profile = client.beta.user_profiles.create(
    name="Example Co",
    policy_attestations={
        "efs_edc_20261119": {
            "type": "list",
            "eligibility_list_id": "elst_011CZkZEw1jJdr7oATSiWoB2",
        },
    },
    betas=["platform-efs-attestation-2026-11-05"],
)
print(profile.id)
```

The `eligibility_list_id` value is the ID printed by the first call. The new profile's ID begins with `uprof_` and must be stored.

Approval is Anthropic's stage, and a created profile is not yet an approved one. The platform calls `client.user_profiles.retrieve(profile_id)`, inspects `profile.programs`, and proceeds only when `programs.efs.status` equals `active`. C# and Go spell that field `Programs.Efs.Status`.